A drone-mapping company is porting its Claude capacity checker from a Python prototype to a Rust edge service and a Java back office. Pasting the Python attribute path into either language doesn't work.

Anthropic's SDKs expose the Rate Limits API as two resources: one for the organization, and one for workspaces, nested under `workspaces`. The spelling differs by language.

| Language | Organization limits | Workspace limits |
|---|---|---|
| Python | `client.organization.rate_limits` | `client.organization.workspaces.rate_limits` |
| Rust | `client.organization().rate_limits()` | `client.organization().workspaces().rate_limits()` |
| Java | `client.organization().rateLimits()` | `client.organization().workspaces().rateLimits()` |

Python uses plain attributes. Rust keeps the snake_case name and calls each step as a method. Java also calls methods and switches to the camelCase `rateLimits()`. In all three languages the endpoints require Admin API credentials, and the default client reads the Admin API key from `ANTHROPIC_API_KEY`.